**I set `access_type` to `passthrough` two minutes ago and `linked_billing_required` hasn't gone away. Did the update fail?**

Not necessarily, since the change can take about 10 minutes to take effect. For an organization that Anthropic has limited to billing customers, the Claude API's linked billing beta (part of Claude Platform OAuth) returns 403 `linked_billing_required` when the user profile being billed has an `access_type` other than `passthrough`. The fix is to update the profile with this value:

```json
"access_type": "passthrough"
```

Wait out those minutes and resend. If the refusal continues, recheck the two causes that come earlier: the request doesn't bill a customer at all, or the profile is linked to the organization that owns your app, which works only in **Testing** status.